**On-call runbook: a subagent has stopped making progress**

This runbook is for multiagent sessions in Claude Managed Agents, which is in beta and requires the `managed-agents-2026-04-01` header. Each agent works in its own session thread. The primary thread is the session-level stream at `/v1/sessions/{session_id}/events/stream`.

**Step 1: Check the primary thread first.** When a subagent needs your client, whether for permission to run a tool or for a custom tool's result, the server cross-posts the event there. Its `session_thread_id` names the thread that asked.

**Step 2: Look for a blocked thread.** A waiting subagent produces a `session.thread_status_idle` event that has its own `id` (such as `sevt_01ABC...`), a `session_thread_id` (such as `sthr_01DEF...`), an `agent_name` (such as `code-reviewer`) and a `stop_reason`. If `stop_reason.type` is `requires_action`, the `event_ids` array lists the pending events, for example `sevt_01XYZ...`.

**Step 3: Decide what is owed.** A call waits for permission when its policy is `always_ask`, or when its policy is `auto` and the server reached no determination. Grant or refuse with a `user.tool_confirmation` event that carries `tool_use_id`. A custom tool call is answered with `user.custom_tool_result` and `custom_tool_use_id`. You don't have to route either reply, because the server delivers it to the correct thread.

**Step 4: If the primary thread shows nothing but a tool never ran, open the subagent's stream.** A call that the server denies under `auto` is not cross-posted. The call's event and its error tool result exist only at `/v1/sessions/{session_id}/threads/{thread_id}/stream`. The subagent keeps running after such a denial, so it isn't waiting on you and there is nothing to confirm.